**Critical paths in Claude Code**

Critical paths are the directories that Claude Code protects from `rm` and `rmdir` commands. The filesystem root, your home directory, and your working directory are among them. Before an `rm` or `rmdir` command runs, Claude Code checks whether its target is one of these directories. The check has a known limit: it can miss some commands. For that reason it is not a substitute for an operating-system control such as sandboxing, which has the operating system limit where Bash commands can write.